**The 4,096-item limit on `updatedPermissions` (TypeScript Agent SDK)**

`updatedPermissions` is the optional `PermissionUpdate[]` on an `allow` result returned by a `canUseTool` callback in the TypeScript Agent SDK, and it is capped at 4,096 items. Each update counts as one item, and each entry in an update's `rules` or `directories` list counts as one more. Above the cap, Claude Code treats the result as invalid and denies the tool call, even though the callback said `allow`. The denial message ends with `updatedPermissions may hold at most 4096 updates, rules and directories in all.` Returning 4,096 items or fewer gets the call allowed.